**Q: Which Claude Tag errors should I just retry before I start digging?**

Three of them call for another attempt first:

- "Couldn't load Slack scopes. Reload the page to try again." appears when the **Slack** page, or a workspace or channel page, fails to load. Reload the page.
- "Couldn't check this channel just now" appears in place of a reply in a Slack channel. Mention `@Claude` again.
- "Something went wrong starting a session" also appears in place of a reply in the channel. Retry first, and investigate it as a session-start problem if it persists.